**When I launch Claude Code from a subfolder, my output styles from the parent folder still work, but the hooks in the parent's `.claude/settings.json` don't fire. Why the difference?**

The two use different lookup rules. For output styles, Claude Code searches the current working directory and its parents, your user directory at `~/.claude/`, and managed settings, so a style defined higher up is found.

Hooks, like the other keys in `.claude/settings.json`, come from the `.claude/` folder of the current working directory only, with no fallback to parent directories. Alongside that file, Claude Code reads your user-level `~/.claude/settings.json` and managed settings. To get those hooks, start Claude Code in the folder that holds them or move them to your user settings.